Half of a language-learning app's flashcard decks came back unreviewed. The script had seen the first batch end, closed its connection, and missed the second batch that the Claude Managed Agents (beta) agent began right afterwards.

Each batch is a workflow run, started by the agent through dynamic workflows. After a run's `workflow_run.status_ended`, the server sends the agent an ending notice and the agent takes a turn on it. During that turn the agent can start another run, so the client checks again for open runs, adding any new `workflow_run.created` to the set it tracks, before it calls the work done.

The notice itself is not an event on any stream, so there is nothing to wait for by that name. The events of the agent's turn do appear. The turn is skipped only when the run ended because the session was archived or terminated.